**Question:** What gets lost when Claude Desktop finally deletes an SSH or WSL session whose deletion had been postponed?

**Answer:** In Claude Desktop on third-party (3P) with `codeSessionRetentionIncludeSshAndWsl` set to `true` (version 18.19841.0 or later), a delayed session is usually deleted once it has been idle for the `codeSessionRetentionDays` period plus 37 days. If the app is connected to the SSH host at that moment, it ends the session's Claude Code process first, and the background commands of that process stop with it. Messages still waiting to be sent are lost, and so are unsaved edits. A process that the app couldn't end, because the host wasn't connected or the session was in WSL, can go on running on the host or inside the WSL distribution after the session is gone.